# Reference: permissions and Bash commands in Claude Code 2.1.348

Claude Code 2.1.348 was released on December 15, 2026. The table sorts its permission-related changes by the mode or platform in which each applies.

| Where | What the release did | Limit |
|---|---|---|
| Auto mode | Improved the prompt shown after it blocks a command, so that commands with pipes or `&&` could be allowed for the session, not just once | Concerns the prompt that follows a block |
| `claude -p` and `dontAsk` mode | Had Claude run a program directly instead of giving up | Applies when a permission rule allows the program but not through `xargs` |
| Screen reader mode | Added a note field to permission prompts | Select an option first, then press Tab |
| Windows | Added a check refusing an `rm` of the home folder | Covers only an `rm` typed directly in a Git Bash command, not a script, `bash -c` or PowerShell |
| VS Code | Added files that Claude changes with Bash commands to Review Session Changes | Auto or bypass permissions mode, in Git repositories only |

Two rows matter together for people who use auto mode in VS Code. A chained command that auto mode blocked can be allowed for the whole session, and files that Claude changes through Bash in that mode appear in Review Session Changes when the project is a Git repository.

The Windows row is narrow. An `rm` of the home folder that is wrapped in `bash -c` gets past the check.